Two services at a logistics company need a second model to step in when Claude declines. One uses a Claude SDK. The other is an old scheduling job that posts raw HTTP requests to the Claude API.

Claude Platform offers three routes. Server-side fallback, where the API does the retrying, comes first whenever it is available, because it takes one request instead of two. Client-side fallback, a beta SDK middleware for the Messages API that resends a refused request to the next listed model, suits the SDK service if the API can't retry for its model or platform.

When a retry has to be made from the HTTP job, there is no SDK to host middleware. Its developers write the retry themselves and use fallback credit, the credit that client-side fallback redeems so a cached conversation isn't billed as a second cache write. A hand-written retry also fits any app needing custom logic.